# How to compact a conversation with `BetaCompactionConfig`

Compaction in the Claude beta Messages API summarizes a conversation so that one block can stand in for the messages it covers. The `BetaCompactionConfig` object controls it. These steps describe one cycle.

1. **Send the parameter when you want compaction to happen.** `BetaCompactionConfig` has no trigger and no pause flag. Including the parameter in a request is what causes the compaction, and it covers the whole conversation.

2. **Decide which summarization prompt applies.** The server uses its own prompt unless you supply `instructions`. When you supply them, they replace the server's prompt for that request. An empty value, or one made only of whitespace, is treated as if `instructions` were absent, so the server's prompt applies.

3. **Expect one block in return.** The response is a signed `compaction` block, returned alone. Nothing is sampled after that block, so the compacting request does not also produce a further reply to the conversation.

4. **Send the block back in a later request.** Put the `compaction` block first in `messages`, in place of the messages that it summarizes.

As an example, suppose a conversation of forty messages is compacted. The request returns only the signed block. The later request opens its `messages` list with that block where the forty messages used to be.